Programmatic tool calling is a Claude API feature in which Claude writes code that invokes the tools you define. That code runs inside a code execution container, the sandbox provided by the code execution tool. With traditional tool use, each tool call costs a round trip through the model. Programmatic tool calling removes that per-call requirement, because the script itself makes the calls. The feature needs code execution tool version `code_execution_20260120` or later.